**Parameter retirement in the Anthropic Python SDK**

Retiring a parameter before a major version follows four steps in the Anthropic Python SDK, as laid out in its CLAUDE.md contributor guide:

1. Keep the parameter in the signature, and keep it working.
2. Emit a `DeprecationWarning` when it is passed, with a `stacklevel` that points at the caller's line.
3. Add a `@deprecated` overload, so type checkers flag the call too.
4. Remove it at the next major version and record the removal in `MIGRATION.md`.